The completion badge for "AI Fluency for students" marks that a learner has passed the final quiz of that Claude Academy course. It is added to the learner's account once the quiz is passed, which takes a score of 80% or higher. Reaching the quiz is not what triggers the badge; the passing result is the condition for it appearing in the account.